An expired key, a deactivated key and a key that the server does not recognize all lead to the same result on the Compliance API: HTTP status 401 Unauthorized. A job that meets this response should stop retrying until someone has dealt with the credential. Two repairs are available, re-enabling the existing key or replacing it, and the request can be resent after either one.